`anthropic-version` and `anthropic-beta` are two headers defined for the Claude API's Delete Organization Webhook Endpoint method, which is in beta. `anthropic-version` is an optional string. `anthropic-beta` is an array of AnthropicBeta values, and it must include `webhooks-2026-10-07`, since a request without that beta header returns `404`. A request that sets both can use these curl flags:

```bash
-H 'anthropic-version: 2026-10-21' \
-H 'anthropic-beta: webhooks-2026-10-07'
```